**Our support agent on Claude Managed Agents has to be really accurate. My plan is to define an outcome for every answer, or else add a checker agent. Which is better?**

Neither. In Managed Agents (beta), conversational sessions and agents that answer a stream of questions or requests, such as Q&A, support or a solver, should use plain `user.message`. Don't define an outcome per answer, don't add checker agents, and don't build a client loop that re-checks replies. This holds however much accuracy matters. An outcome, started with `user.define_outcome`, is the rubric-graded revision loop meant for a session whose job is one deliverable, such as a report, a dataset or a PR. A support reply doesn't fall into that group.